For two releases, a trivia-night host bot has run on Claude Haiku 4.5 through Microsoft Foundry (hosted on Azure). Marathon games pile up rounds of banter, and the developer's fix is a script that deletes everything before the last few questions. She would rather have the API summarize the earlier rounds.

That is threshold compaction, a beta Messages API feature that replaces older context with a summary at a token threshold. To use it with a Haiku model, she should move to Claude Haiku 5.5. It is the only Haiku model listed on Microsoft Foundry (hosted on Azure), and Claude Haiku 4.5 is absent.

Switching platforms to Microsoft Foundry (hosted on Anthropic) or Claude Models on Google Cloud (Google managed) would not help: both also list Claude Haiku 5.5 alone among Haiku models.